**How can I tell who added a connector, and why is `created_by` sometimes null or missing a name?**

In the beta Claude Connectors API (Claude Enterprise only), `created_by` takes one of three actor forms: `user_actor` for a member, `api_actor` for an Admin API key (its `api_key_id` starts with `apikey_`), or `system_actor` for an automated Anthropic process.

A `user_actor` has null `name` and `email_address` after that person leaves the organization or deletes their account.

The whole field is null when the creator is unknown. That happens for a connector added before 2026-07-01 UTC at the URL of one of Anthropic's default connectors, since either Anthropic or a member could have added it. Rarely, it happens because the adding account no longer exists.